A first-year graduate student has just received an account on the department's GPU cluster and wants to send his first protein binder design run straight there, skipping the lab's single-GPU machine.

The cluster README for Binder Gauntlet, Anthropic's plugin for designing de novo miniprotein binders, advises a different order. Route A runs the design loop on one GPU, while Route B turns each GPU step into a batch job on a cluster, and the README says to do Route A once first. The reason is `TOOLS.md`, the file in which the user tells Claude how to call each design tool. A single-GPU run proves that file before the cluster adds its own unknowns. Route B had not yet been run on a customer's cluster when the README was written, and the README tells users to expect site adjustments.